Left without guidance, model-based graders reliably side with the longer of two answers. A developer evaluating a Claude API support assistant should therefore tell the grader that extra length earns nothing by itself, which counters verbosity bias. The same instructions should name particular properties that can be checked, for example whether the reply answers the question that was asked, and should not simply ask "which is better?". Such a list of properties is the LLM judge's concrete rubric.